Live simultaneous interpretation, available in both directions for the whole event, supported a program delivered in two languages at Code w/ Claude 2026 Tokyo. English was the primary language of the sessions and also the language of office hours. A number of talks were given in Japanese instead, and attendees could identify them by a mark on the agenda.